**When to set `keep-coding-instructions: true`**

`keep-coding-instructions: true` belongs in the frontmatter of a Claude Code output style (a saved set of role, tone, and format instructions) whenever the agent is still doing software engineering work. A code-review persona is one example, because reviewing code benefits from Claude Code's security and code-quality guidance. A style that replaces the role entirely should leave the coding instructions out. The setting applies only to sessions on Claude Code's full system prompt and has no effect on the shorter one.